Teams that prefer a graphical interface to API calls can still manage Claude Platform on AWS workspaces. Two consoles support creating, updating and archiving a workspace, in addition to the Admin API. One is the AWS Console. The other is the Claude Console, which comes with a requirement: these workspace changes are open only to someone who holds the Admin role.